**Claude Desktop 20.10192.0 and merged instructions**

Version 20.10192.0 of Claude Desktop on third-party (3P) marks a change in how **Merge into existing** treats instructions when both projects have them. From 20.10192.0 on, merging an imported duplicate into an existing project shows the imported instructions for your review even if the existing project already has instructions of its own. In versions before 20.10192.0, a merge in that situation deletes the imported instructions.